Making a first call to the Claude API is something a newcomer can learn in minutes. A developer who plans to integrate Claude into an application, but has never sent the API a request, can open platform.claude.com/docs/en/get-started and learn there how that initial call is made. In the Claude Platform docs, the page at this address goes by the name Quickstart.